**Code review: environment variables in a Claude Code project settings file**

A pull request adds this project-level `.claude/settings.json`:

```json
{
  "env": {
    "CLAUDE_CONFIG_DIR": "/opt/team/claude-config",
    "CLAUDE_CODE_TMPDIR": "/opt/team/tmp",
    "TMPDIR": "/opt/team/tmp"
  }
}
```

**Comment 1, blocking.** All three entries should come out. Claude Code 2.1.251 (August 28, 2026) stopped the `env` block of a project-level `.claude/settings.json` from setting `CLAUDE_CONFIG_DIR`, `CLAUDE_CODE_TMPDIR`, `TMPDIR`, `TMP` or `TEMP`. The places left for them were the shell, user settings and managed settings. A shell version looks like this:

```bash
export CLAUDE_CONFIG_DIR=/opt/team/claude-config
export CLAUDE_CODE_TMPDIR=/opt/team/tmp
export TMPDIR=/opt/team/tmp
```

**Comment 2, on the planned follow-up.** The author intends to add `ANTHROPIC_CUSTOM_HEADERS` to this file later, carrying an `Authorization` header. Expect an approval step. In 2.1.251, that variable began to require approval when it came from project or managed settings and set a header for credentials, organization or tenant, routing, or API behavior. `Authorization` and `Host` were both named as examples. Moving the variable from project settings to managed settings would not avoid the step, because the rule covered both.

**Comment 3, for information.** The author also asked whether a command running in the sandbox could tamper with the files that hold Bash command output. Version 2.1.251 changed how Claude Code created those files and read them back for sandboxed commands, so that such a command could neither redirect nor replace them.